**The December 7, 2026 cutoff and the 12-month period**

December 7, 2026 divides purchased Claude balances into two groups. A purchase made earlier than that day has no expiration. One made on that day or later generally lasts for 12 months from the purchase date, whether it was a one-time purchase, a usage bundle, or an auto-reload purchase. Some jurisdictions have different expiration dates. This is the expiration rule for usage credits, the pay-as-you-go funds used on Claude Pro, Max, and Ultra plans after included limits run out.